Handing a repair to Claude Code is one option once risk detection has flagged a Claude Managed Agents agent and recommended a fix. To read the prompt for that repair, an administrator clicks **Show full prompt**, and to send it to Claude Code, the administrator uses **Open in**. Both are found under the heading **Fix with Claude Code**. Making the change by hand is the alternative, and that path begins with a click on **Open agent**.